**Questions and answers: reading and managing rows in Claude Code's agent view**

Agent view is a research-preview screen in Claude Code, opened with `claude agents`, where each background session has a row.

*Why is a failed session listed under `Completed`?*
Group names don't match session states one-to-one. `Completed` holds finished, failed and stopped sessions together.

*What puts a session in `Ready for review`?*
An open pull request that needs review or has failing checks. That group and `Needs input` appear above `Working` and `Completed`.

*What is the `… N more` row?*
It stands for completed sessions that don't fit on screen. `Completed` only gets the vertical space left over after the live groups. When the terminal is short, the header also compacts to one summary line so that working sessions and those needing input remain in view.

*Can I keep one session at the top of its group?*
Press `Ctrl+T` to pin it. Pinning also keeps the session's process running while it's idle. To arrange rows by hand, use `Shift+↑` and `Shift+↓`, and use `Ctrl+R` for a new name.

*Why won't a group collapse?*
`Enter` on a header collapses the group except while a filter is active. During filtering, all groups stay expanded.

*I pressed `Ctrl+X` once. Is the session deleted?*
No. The first press stops the session. Deletion takes another `Ctrl+X` within two seconds, and `Esc` cancels the confirmation.

*Can I delete a session that wouldn't stop?*
Yes. If the stop attempt fails, for instance because the background service isn't responding, the confirmation lasts two more seconds, and the delete ends the session's process itself.